**`to_session_thread_id` and `from_session_thread_id`**

`to_session_thread_id` and `from_session_thread_id` are the fields that make cross-thread messages traceable in a multiagent Claude Managed Agents session. The first is read on `agent.thread_message_sent` events and names the thread that the message goes to. The second is read on `agent.thread_message_received` events and names the thread that the message came from. Each event thus points at the thread on the other end of the exchange.